Two home-built processes keep a wind-farm maintenance assistant alive: one loops over model calls, and the other runs the assistant's shell commands in containers on the operator's cluster. The developer who maintains them wants a supported replacement that still runs on that cluster.

Self-hosted Claude Managed Agents matches that layout. The operator runs three things itself: the server, the server's database, and the sandboxes. Programs called workers take work from the server and run the agent's shell and file tools inside those sandboxes, which covers the job of the second process.

Access has to be requested, and the route is the company's Anthropic account team. A developer who belongs to a Claude Console organization that already has access signs in to the Claude Console and switches to that organization.